**Our agents moved to Claude Fable 5. Must we keep an older model around just for Dreams?**

Not for model support reasons. On July 10, 2026, Dreams added Claude Fable 5 to its supported models, and Claude Sonnet 5 was added on the same day. Either one could be used with the feature from that date. Claude Opus 5 followed later, on August 1, 2026.

One condition matters for planning: Dreams was labeled a research preview in both of those announcements, and gaining the new models did not change that status. The Supported models list for Dreams on the Claude Platform is the place to confirm any model other than these three.